Plugins API uploads come in two forms for a Claude Enterprise organization that publishes from its own pipeline:

```http
POST /v1/organizations/plugins
POST /v1/organizations/plugins/{plugin_id}/versions
```

The first uploads a new plugin. The second takes the ID of a plugin that already exists and uploads a new version of it. As `POST` endpoints, both accept an Enterprise Admin API key with the `write:plugins` scope.